# Review Notes: Security Findings in an MCP Host

A team submitted a host for review. In the Model Context Protocol (MCP), a host is the LLM application that initiates connections to servers, the services that provide context and capabilities. The findings below compare its behavior with the key principles of the 2026-07-28 specification.

**Finding 1: The host invokes tools without asking.** Tools are functions for the AI model to execute, and they represent arbitrary code execution. The Tool Safety principle requires appropriate caution: a host must obtain explicit user consent before invoking any tool. Users should also understand what a tool does before they authorize it.

**Finding 2: Annotations from every server are taken at face value.** Descriptions of tool behavior, annotations among them, should be considered untrusted unless they come from a trusted server. The host draws no such distinction.

**Finding 3: User data goes to a server as soon as it connects.** Data Privacy requires a host to get explicit user consent before exposing user data to servers. That data should also be protected with appropriate access controls.

**Finding 4: Resource data is forwarded to another service silently.** Hosts must not transmit resource data elsewhere without user consent.

**Finding 5: No screen shows pending activity.** Under User Consent and Control, users must explicitly consent to and understand all data access and operations, and they must keep control over what data is shared and which actions are taken. Implementors should provide clear UIs for reviewing and authorizing activities.